Error code `-32601` (`Method not found`) is the JSON-RPC error that a Model Context Protocol (MCP) server on Streamable HTTP, revision 2026-07-28, MUST send with `404 Not Found` when it does not implement the requested RPC method. The JSON-RPC error body serves a second purpose. It separates this case from a `404` returned by a legacy server on HTTP+SSE, the transport from protocol version 2024-11-05, that does not host the modern MCP endpoint.